**Q: My local MCP server wraps git, and I build the command as a template string with the branch name dropped in. It works fine in testing. Anything wrong with that?**

That pattern is open to command injection, where input passed through a shell gets run as commands. The security reference of the `build-mcpb` skill, in Anthropic's `mcp-server-dev` plugin, says a server that spawns processes should never pass user input through a shell, and it labels the interpolated form catastrophic:

```typescript
// ❌ catastrophic
exec(`git log ${branch}`);

// ✅ array-args, no shell
execFile("git", ["log", branch]);
```

When wrapping a CLI, build the full argv (the argument list) as an array. If your tool accepts flags at all, validate each one against an allowlist.